**Q: I'm totaling read and write calls for a quarterly report covering April to June 2026. Can I treat the early null days as zero and sum the rest?**

No. In the Claude API's Get Connector Usage endpoint (`GET /v1/organizations/analytics/connectors`, Claude Enterprise plan, `read:analytics` scope), `read_call_count`, `write_call_count` and `unclassified_call_count` are null, never 0, when the value cannot be stated. That happens when the read/write split is not enabled for the organization or the day predates 2026-05-29.

A date-range total is the sum of the per-day values, but a window extending before 2026-05-29 should be treated as null rather than summed over only its covered days. Rollup mode, which uses `starting_date` and `ending_date`, applies both rules server-side. To report a total, use a window starting on or after 2026-05-29.